A retired bus mechanic named Walt tried talking to Claude on his Android phone for the first time, asking about tomato blight. When the conversation ended, a question appeared with two buttons, and he called his granddaughter to ask which to press.

That prompt appears after a user's first voice conversation in Claude for iOS or Android. It asks whether to allow Anthropic to use voice chat data, which is how a user opts in to sharing voice recordings to help improve voice mode and dictation. Tapping "Allow" opts in. Tapping "Not now" leaves sharing off, which is the default. Sharing is available on Free, Pro, Max, and Ultra plans, but not on Team and Enterprise plans or to organizations with zero data retention (ZDR). Walt's voice sharing choices live in Settings > Privacy in the mobile app.